**Common patterns for Claude Code plugin commands**

The file `examples/plugin-commands.md` belongs to the command-development skill, which is part of the plugin-dev plugin in Anthropic's anthropics/claude-plugins-official repository. After ten worked examples of slash commands, it gives a summary of seven common patterns for Claude Code plugin commands: plugin script execution, plugin configuration loading, plugin template usage, agent invocation, skill reference, input validation and resource validation. Each pattern comes with a one-line snippet and a note on what to use it for.